On Claude Platform on AWS, webhooks for Claude Managed Agents come with the same listed support as on the Claude API. The supporting API is Managed Agents, the status is beta, and the coverage is all models. Webhooks notify a registered endpoint of major state changes in long-running sessions, which removes the need to poll for them.